**The 64-thread limit of the default completion executor**

The completion executor, which starts async requests and runs chained callbacks for an Anthropic Java SDK client, has up to 64 threads by default. Once all 64 are occupied, new work runs on whichever thread submitted it. Blocking callbacks are one way to reach that state. The submitting thread may be the one that made the Claude API call or one of the HTTP client's own threads, and either can end up blocked.